**Q: Our terminal users have the company MCP servers. People in the Claude Desktop app don't. Why?**

It depends on where in the app they work. `managedMcpServers` is the managed setting that provides remote MCP servers to Claude Code users (v2.1.259 or later), and Claude Code doesn't read it in two Claude Desktop app situations: Cowork sessions, and the Code tab on a third-party deployment. Users in either situation don't receive the provided servers, even when the setting is correctly placed in an admin source.

Be aware that Claude Desktop has its own managed setting with the same name. Its value is an array with a different entry shape, so don't copy one into the other. Claude Code doesn't accept the array form and records a notice instead of loading it.